**I'd like my Managed Agents outcome to keep revising for 50 rounds if needed. Can I set that, and what happens if I set nothing?**

Fifty is over the limit. In Claude Managed Agents, a `user.define_outcome` event starts a session on a deliverable that is graded against your rubric on each iteration. Its `max_iterations` field has a maximum of 20. The field is optional, and leaving it out gives you the default of 3. To use the largest allowed value from the TypeScript SDK:

```typescript
await client.beta.sessions.events.send(session.id, {
  events: [
    {
      type: "user.define_outcome",
      description: "Write a competitor-pricing report as report.md",
      rubric: { type: "text", content: "- Every claim cites a source URL" },
      max_iterations: 20,
    },
  ],
});
```